**When the one-hour cache setting seems ignored**

Tomás wrote `"promptCacheTtl": "1h"` in his Claude Code settings, yet he suspects his main conversation isn't getting the hour. He inherited his setup from a colleague and isn't sure what else is configured.

Four controls decide how long the prompt cache holds the main conversation in Claude Code, and they rank in this order:

1. `FORCE_PROMPT_CACHING_5M`, which takes precedence over everything else
2. `CLAUDE_CODE_PROMPT_CACHE_TTL`
3. the `promptCacheTtl` setting
4. `ENABLE_PROMPT_CACHING_1H`

Tomás should check the first two per-session overrides, since either one outranks his settings key. The order also works the other way: `"promptCacheTtl": "5m"` wins over `ENABLE_PROMPT_CACHING_1H`, which ranks last. He should confirm his version too, because `promptCacheTtl` requires Claude Code v2.1.242 or later.